Before a renewal call, an account owner's counsel needs a quick view of where each clause of a much-amended agreement stands today and when it was last touched. The commercial-legal plugin in Anthropic's claude-for-legal repository includes the amendment-history skill, whose Mode 1 summary of all changes contains a "Net current state" table with four columns:

```markdown
| Provision | Current position | §Ref | Last changed |
|---|---|---|---|
| [clause] | [plain English summary] | §[X.X] | Amendment N, [date] |
| [clause] | [unchanged from base] | §[X.X] | Base agreement |
```

Provision names the clause, Current position summarizes it in plain English, and §Ref gives its section. Last changed names the amendment and its date. For a clause that no amendment altered, it names the base agreement, so the counsel can tell revised terms from original ones row by row.